# Troubleshooting: a tool's GitHub token is ignored behind a self-hosted Agent Proxy

**Applies to:** Claude Tag sessions in a self-hosted environment that use a self-hosted Agent Proxy (public beta) and Anthropic-managed git, the setup in which Anthropic makes the session's GitHub requests.

**Symptom:** A tool in the session sends its own GitHub token in the `Authorization` header, but the request runs as the session's GitHub identity.

**Cause:** The proxy relays this traffic. It decrypts the session's requests to github.com, which serves git, and to GitHub's API, upload, and archive hosts, then sends each one whole to Anthropic. Anthropic makes the request. The proxy removes `Authorization`, `Proxy-Authorization`, and any headers you set it to remove, so the tool's token isn't used and the session's Anthropic-managed git access applies.

**If the tool isn't git:** Requests from other tools are relayed too when those tools trust the proxy's interception CA (certificate authority).

**If the host is GitHub Enterprise:** Relayed traffic can include requests to a GitHub Enterprise host that your organization has registered with Claude. That holds even when all of the session's repositories are on github.com.

**If the token sits elsewhere in the request:** Values in a query string or a body aren't removed. Anthropic receives cookies, tokens in the query string, the body of each relayed request, and GitHub's response.

**How ordinary requests differ:** For a request that the proxy forwards itself, it takes the session's `Authorization` header and `Proxy-Authorization` out of the check, the request description it sends Anthropic first. Anthropic learns the name `Authorization` but not its value, though a credential for the session still arrives in a separate field. When the proxy forwards `Authorization`, only the request's own host receives it.